**If I never set effort on Claude Fable 5.1, what am I getting, and should I change it?**

You are getting `high`, the default. Effort is the primary control on Claude Fable 5.1 for trading intelligence against latency and cost, and it has five levels: `low`, `medium`, `high`, `xhigh`, and `max`.

Whether to change it depends on measurements from your workload. Begin at `high`, then run the four other levels through your own evals, meaning test cases that represent your real tasks. If latency or cost is higher than a task warrants, effort is the setting to examine. Stepping down to `medium` or `low` makes sense where those evals show that quality holds.